**Evaluation pipelines for prompts**

An evaluation pipeline scores a prompt so that the developer can iterate on it using objective metrics. For a Claude API application, this route demands more work and more cost than trying the prompt once or a few times by hand. In return, the developer gains much more confidence in the prompt's reliability. It is the third of the typical options after drafting a prompt.